**Q: I'm writing a thin HTTP wrapper around the Claude API's file listing. Which Anthropic-specific headers does that endpoint take, and are any mandatory?**

List Files (`GET /v1/files`) in the Claude API's beta Files API accepts three such headers, and all three are optional: `anthropic-version` (a string), `anthropic-beta` (an array of `AnthropicBeta` values) and `anthropic-workspace-id` (a string). Authentication is sent separately from these. A typical request to `api.anthropic.com` sends `anthropic-version: 2026-10-21` along with a bearer token:

```bash
curl https://api.anthropic.com/v1/files \
    -H 'anthropic-version: 2026-10-21' \
    -H "Authorization: Bearer $ANTHROPIC_API_KEY"
```

The equivalent request on Claude Platform on AWS also sends `anthropic-workspace-id`, set to `$ANTHROPIC_AWS_WORKSPACE_ID`, so your wrapper should let callers supply it.